Rafael administers developer laptops and pushes tool updates through a script. On some machines the script stopped in the middle of updating Claude Code because a question appeared asking the user to consent to the organization's managed settings.

Claude Code 2.1.246 (August 25, 2026) changed that timing for two commands:

```
claude install
claude update
```

Instead of prompting mid-command, both commands now defer a pending managed-settings consent prompt to the next interactive session. The prompt is postponed, not removed: the developer meets it the next time they open Claude Code interactively. Rafael can run either command from his script on 2.1.246 or later without that consent question interrupting it, and he should tell developers to expect the prompt when they next start an interactive session.